**`claude doctor` and flawed settings files in Claude Code 2.1.359**

`claude doctor` lists the Claude Code settings files that need repair after a breaking change in version 2.1.359 (January 5, 2027). That release changed the handling of a settings file containing a mistake, a comment or a trailing comma. The deny, ask and `sandbox` rules in such a file could now take effect, and they could block commands. The release notes advised running the command and fixing each file it lists:

```
claude doctor
```